Section 10.2, Additional Considerations, of FDA-Clinical-Protocol-Template.md in Anthropic's anthropics/healthcare repository is the place to describe any considerations that the clinical trial protocol template does not currently cover. The examples it gives are particular institutional requirements and requirements related to an Institutional Review Board (IRB). It consists of that instruction and an `<Insert text>` placeholder.